**Q: cma-dispatcher port, cert paths, JSON logs?**

`cma-dispatcher`, which dispatches Claude Managed Agents sessions to Kubernetes sandbox pods, serves HTTPS on the address in `-listen`, and the default is `:8443`. Its serving certificate comes from `-tls-cert-file`, defaulting to `/etc/cma-dispatcher/tls/tls.crt`, and the key comes from `-tls-key-file`, defaulting to `/etc/cma-dispatcher/tls/tls.key`. Mount your certificate and key at those paths, or point the flags somewhere else. Logs are `text` by default, and `-log-format` also accepts `json`. Every one of these flags takes its default from the `CMA_DISPATCHER_*` variable of the same name, so JSON logging can be switched on from the environment:

```sh
CMA_DISPATCHER_LOG_FORMAT=json
```